The head of regulatory affairs at a mid-sized pharmaceutical firm has no programmers on her team. She assumes that automating any part of protocol drafting means asking engineering to build a custom tool, and that request has sat in a queue for months.

Her team is the intended audience for the Clinical Trial Protocol Draft Generation demo skill for Claude. It is designed for regulatory affairs professionals at pharmaceutical and medical device companies who need to draft clinical trial protocols and determine their regulatory pathway without writing code from scratch. The skill turns initial documentation about a device or investigational drug into an initial phase 2 or 3 protocol draft. She can download `clinical-trial-protocol-skill`, review its README.md file, adapt the sample to her team's workflows, and have it uploaded in Claude.ai.